**`start_block_index` and `end_block_index`**

`start_block_index` and `end_block_index` mark the range of content blocks in a `content_block_location` citation, which the Claude API returns for custom content documents (documents supplied as a list of blocks). The start value counts from 0. The end value is exclusive, so the block at that position is not part of the citation. A start of 0 paired with an end of 1 therefore covers the first block and nothing else.

```json
"start_block_index": 0,
"end_block_index": 1
```